# Case timeline: one AWS account, two Claude platforms, then a second account

This timeline follows a team whose organization is approved for Anthropic's Cyber Verification Program, a program that gives approved organizations more access.

**First month: Amazon Bedrock.** The team calls Claude on Amazon Bedrock, and Anthropic can't tell that the AWS account belongs to the approved organization. For Bedrock, the thing to link is the AWS account. The team works through the three setup stages: it identifies the account by entering its ID in the Verification Portal, an admin grants verification access, and the portal verifies the result. The team then turns on the program's access levels under **Access on linked accounts**. Had it wanted Enterprise Frontier Safeguards (EFS) or zero data retention (ZDR) on Bedrock, the link would have been started from AWS instead.

**Later: Claude Platform on AWS.** The team sets up Claude Platform on AWS in the account that it already linked. An AWS account link covers this platform as well as Bedrock, but the setup came after the link, so a refresh is the next step. A refresh verifies the account again and links its new Claude Platform organization to the team's organization. The team can't undo that link itself, so it first checks for reasons to wait, then opens the account on the **Linked accounts** page and clicks **Refresh**. The button is there because the account was linked with the standard portal steps.

**Later still: a second AWS account.** A new group begins using Claude in a separate AWS account and needs the same program. The existing link covers platforms only in the first account, so the second account gets its own link through the same three stages.